**Briefing: Anthropic's guide "The AI investment firm"**

*What it is.* "The AI investment firm" is a guide published by Anthropic on how investment businesses adopt AI. It outlines best practices for AI adoption and describes the work that Claude, Anthropic's AI model, takes on for each team in a firm.

*Where the material comes from.* Anthropic says the guide draws on its own work with buy-side firms. The recommendations are therefore Anthropic's, formed from that work.

*Who it addresses.* The intended readers are investment and trading firms, and the guide names nine kinds:

- hedge funds
- systematic managers
- market makers
- digital-asset firms
- private equity firms
- private credit firms
- venture capital firms
- wealth managers
- financial advisors

*The opening observation.* According to the guide, the firms furthest along on the AI adoption curve no longer confine AI to pilots at the edges of their processes. They have moved on to rebuilding their operating model. The guide spells out what it means by an operating model in three parts: how the work is divided, who does it, and how it is controlled. This description applies to the leading adopters, and the guide does not present it as the condition of every firm.